A `tool_result` block is how an application reports a tool's output back to Claude on the Claude API. The application builds one for client-executed tools, meaning the tools whose code it runs: its own user-defined tools plus `memory`, `bash`, `text_editor`, `computer` and `browser`. The server tools `web_search`, `web_fetch`, `code_execution` and `tool_search` are different. Anthropic runs their code, and the application never constructs a `tool_result` block for any of them.